**I've been poking through `client.beta().agents()` and `client.beta().environments()` looking for a way to get rid of a finished session. Which service has it?**

Neither of those; the sessions service does. With the Anthropic Java SDK, a Claude Managed Agents session (beta) is removed by passing its ID to `delete` on `client.beta().sessions()`:

```java
client.beta().sessions().delete(session.id());
```

In this snippet `session` is the object that `client.beta().sessions().create(...)` returned, and `session.id()` is its identifier. Don't confuse this with `client.beta().environments().delete(environment.id())`, which targets the environment that sessions run in and is possible only when no sessions reference that environment.